When requests to a Claude Code plugin marketplace arrive without the token that a command was supposed to generate, check how the marketplace URL starts. Anything other than `https://` at the front means the command never ran, and only the values listed under `headers` on that `url` source were sent. The skipped command is the source's `headersHelper`, the field that names a command whose printed JSON object Claude Code sends as request headers.